A developer who wants a long Messages API conversation summarized earlier than at 150,000 tokens can choose a smaller number, down to a floor of 50,000 tokens. Those two values are the default and the minimum that applied in Anthropic's test on Claude Haiku 5.5. The setting they describe is the trigger for compaction at a token threshold, the prompt size at which the conversation gets replaced with a summary.